A shop owner merging two mailing lists keeps finding the same city typed in different ways, and he also wants to know what share of customers ticked the newsletter box. The `/explore-data` skill in the data plugin of Anthropic's knowledge-work-plugins repository has checks for both kinds of column. For string columns, which include dimensions and free text, it profiles:

```
min length, max length, avg length
empty string count
pattern analysis (do values follow a format?)
case consistency (all upper, all lower, mixed?)
leading/trailing whitespace count
```

For boolean columns, which hold true/false flags, it profiles the true count, false count and null count, plus the true rate. The case and whitespace checks bear on his city column, and the true rate describes how often the newsletter flag is set.